**Q: What do I see at the end of a `crm-autopilot` cleanup, and do I have to accept everything at once?**

You get a numbered list, and you can approve item by item or in bulk. The cleanup checklist of `crm-autopilot`, a skill in Anthropic's small-business plugin, has Claude show three things for each finding:

- What was flagged
- The evidence, given as an email subject and date or a meeting title and date
- The proposed action, or "flag only" for stage changes

After presenting the list, Claude is told to ask for approval and to write only what has been approved.